Your OAuth app identifies your product to `auth.claude.com` in Claude Platform OAuth (beta). It is a registration with a client ID, name, logo, homepage, and redirect URIs. The registration is held in your Claude organization, the organization account that your company has with Anthropic. Your company isn't the only party with one: each customer that links its organization for billing has its own Claude organization.